**Q: I'm having Claude Opus 5 recreate a dashboard UI from a mockup image. What setup gets the closest match?**

Give it tools for inspecting images and checking its own output. Claude Opus 5 is strong on UI and frontend visual replication, and also on understanding charts, documents and diagrams. Its vision performance is strongest when it can work iteratively: analyze the image, crop in on a region, and visually verify what it has produced. For your dashboard, that means letting it look closely at parts of the mockup and compare its result. If you are choosing where to spend, tool use is a more cost-effective lever for vision than thinking alone.